**Q: My understanding is that `advisorModel` in settings.json always has the last word on Claude Code's advisor. So why is mine off when the key says `"opus"`?**

The key doesn't have the last word, because two per-session overrides sit above it. The `--advisor` flag takes precedence over `advisorModel` for one session. The `CLAUDE_CODE_DISABLE_ADVISOR_TOOL` environment variable turns the advisor off, and `advisorModel` can't turn it back on, whichever model it names.

Check your environment for that variable first. If it isn't the cause, look at your provider: the key, which picks the model answering Claude's server-side advisor tool calls, has no effect where the advisor isn't available, such as Amazon Bedrock. The advisor is also deprecated and turns off starting in January 2027.